Staging a plugin out of sight in a Claude organization marketplace doesn't keep its draft versions private once it is released. Members who are newly granted access can open every earlier version, even those added while it was hidden. The reason is that installation preferences on Team and Enterprise plans apply to the plugin as a whole. Switching away from "Not available," or extending access to more groups, exposes the older versions along with the current one.